Listing, creating, reading and changing Claude Tag bundles can all be automated, but removing a bundle happens in claude.ai. Renaming one, or editing its description or instructions, uses `POST /bundles/{bundle_id}`, and viewing those values uses `GET` on that same path. Making a new bundle uses `POST /bundles`, while seeing the existing ones uses `GET /bundles`. These four requests are the bundle endpoints of the Claude Tag API, a beta on the Claude Enterprise plan whose paths begin with `https://api.anthropic.com/v1/organizations/claude_tag`.